Turning off only up-front thinking is a Claude API lever aimed at time to first visible output, meaning the wait before a user sees any part of the reply. Up-front thinking is the reasoning a model does ahead of that first output. Removing it helps only where replies would otherwise open with a long think. It can also cost quality, as turning thinking off completely can, and only some Claude models accept the setting, at some effort levels.